While writing onboarding notes for his team's tools, a technical writer wants to state which edition of the outside weakness catalog sits inside the Claude Security plugin for Claude Code, who publishes it, and on what terms the plugin uses it.

He finds all three details in the plugin's `NOTICE.md` file, at `plugins/claude-security/NOTICE.md` in the anthropics/claude-plugins-official repository. The plugin's CWE data is derived from the Common Weakness Enumeration (CWE) catalog, Version 4.20. The publisher is The MITRE Corporation, which makes the catalog available at https://cwe.mitre.org/. The plugin uses the data under the CWE Terms of Use, found at https://cwe.mitre.org/about/termsofuse.html, and reproduces those terms as they require. His notes can therefore cite the catalog, Version 4.20, MITRE and the CWE Terms of Use.